An `ask` decision from a Claude Code hook pauses the action for a person to confirm, but in a non-interactive run nobody can answer, so Claude Code denies the call. A release gate therefore allows staging from the pipeline on main, where the approved merge is the approval. Here `decide` is the script's helper that prints the decision and exits:

```bash
mcp__deploy-staging__release)
  [ "$GITHUB_REF" = "refs/heads/main" ] && decide allow "pipeline release from main"
  decide ask "This ships $version to staging. Approve only if you own this release." ;;
```

An engineer could set `GITHUB_REF` by hand, which skips only the prompt they would have answered themselves.